A long-running data-migration agent does two things by hand: it replaces old turns with its own summary, and it adds new tool definitions partway through a job. Both change what was sent earlier, and the developer wants the model's prior reasoning to remain usable.

Preserved thinking on the Claude API checks that the conversation before a replayed `thinking` block is unchanged, so append-only changes are the safe shape. Two newer betas supply an append-only form for changes that have none without them.

On-demand compaction, beta `compact-2026-09-04`, covers summarizing and has a form in which thinking in the kept turns stays valid. It is requested with this field:

```json
"compaction": {"type": "summarize"}
```

Defining a tool inside a message, beta `inline-tools-2026-09-15`, is the second form and fits the mid-job tools. Each beta has its own platform coverage, which the developer should check before relying on it.